Estimators at a construction company upload plans to Claude, and a developer is writing the runbook for outages of the server that screens them. His draft says one setting always stops files and the other always passes them.

The behavior of Inference hooks is less absolute. This Claude Enterprise feature gets allow or deny verdicts from an AI security server, and its file checks are in beta. Under **Failure handling**, the normal rule is that **Block the request** refuses a file and **Allow the request** lets it proceed. The runbook needs two exceptions. Some failures can refuse a file under either setting, even when file checks are off. And when Anthropic can't read whether the organization may use Inference hooks, a file goes through unchecked despite **Block the request**, with the organization's size limit not applied.